**We're weighing a model switch, and a colleague told me Vanta moved to Claude in under a week. Did they?**

That matches what Vanta reported. Iccha Sethi, VP of Engineering at Vanta, said: "Switching to Claude was easy. It took us less than a week to complete the process—from evaluation and testing to implementation—and the transition was seamless." The under-a-week figure therefore covers evaluation and testing as well as the implementation itself. Vanta's case study also reports that Claude shortened its implementation timeframe from weeks to just a few days. Implementation speed was a critical factor in Vanta's choice of Claude for its compliance remediation instructions, alongside code generation results in its evaluations. These are Vanta's own figures for its own project.